The `video-sdk/linux` skill belongs to the partner-built Zoom plugin for Claude and lives in the GitHub repository anthropics/knowledge-work-plugins at `partner-built/zoom-plugin/skills/video-sdk/linux/SKILL.md`. It gives Claude guidance for developing with the Zoom Video SDK on Linux, covering C++ headless bots, raw audio/video capture and injection applications, custom UI integrations with Qt or GTK, and Docker support. Its front matter marks it as not user-invocable and lists six triggers:

```yaml
name: video-sdk/linux
user-invocable: false
triggers:
- linux video sdk
- zoom linux
- raw data linux
- qt zoom
- gtk zoom
- virtual audio linux
```